`tool_search_tool_result` is a content block in the Claude Messages API with a `tool_use_id`, an optional `cache_control` and a `content` object. The `content` is either a `tool_search_tool_search_result`, which has a `tool_references` array, or a `tool_search_tool_result_error`. The error object has an optional `error_message` and an `error_code` of `invalid_tool_input`, `unavailable`, `too_many_requests` or `execution_time_exceeded`.

```json
{
  "type": "tool_search_tool_result",
  "tool_use_id": "TOOL_USE_ID",
  "content": {
    "type": "tool_search_tool_result_error",
    "error_code": "too_many_requests"
  }
}
```